**A helper's final report in the Claude Cookbook latency recipe**

The helper's final report is the closing text that a helper agent produces, which the agent loop posts automatically to the lead agent's inbox in the Python Claude Cookbook recipe "Multi-agent teams under latency pressure and budgets". One step comes before the posting: the helper reads any message that reached it while it was working. That ordering keeps a redirect from the lead, sent through the `send_message` tool, from being lost.